**Worked example: from one pipeline review to a team routine in Claude Cowork**

Dana, a sales rep, has a pipeline meeting every Monday. She follows Claude Academy's "Pipeline reviews" workflow for Claude Cowork, which scores each open opportunity, flags at-risk deals with a reason, and writes the meeting's review doc.

She starts with a folder on her machine named `Pipeline / 2026-W17`, holding the week's pipeline export, the previous week's review doc and her stage definitions. After she points Cowork at it, Cowork reads those files and saves the scored sheet and new review doc back into the folder.

Dana gives feedback on the draft. Because `/pipeline-review`, a skill from the Sales plugin, is a starting point that can be customized or replaced with a saved skill of her own, she writes:

```
Make what we've done in this task so far into a skill, or edit the /pipeline-review skill with my feedback.
```

Next she wants the review waiting before the meeting. She could open Scheduled in the Cowork sidebar, but she types the command in the prompt instead:

```
/schedule Every Monday at 8am, run /pipeline-review against the current Salesforce pipeline and write the scored sheet and review doc to a new folder under Pipeline named for the week.
```

Her customized `/pipeline-review` now holds her stage criteria, her at-risk thresholds and her review doc format. She shares it with her teammates, so each rep scores their own pipeline the same way and the meeting reads from one consistent doc per rep.